**My Claude Code plugin is a single `SKILL.md` sitting at the plugin root, with no `skills/` folder. Where does its command name come from?**

It comes from the frontmatter `name`. A plugin-root `SKILL.md` has no skill directory to take a name from, so `name` supplies the whole final segment of the command, after the plugin prefix:

```
my-plugin/SKILL.md with name: review  →  /my-plugin:review
```

If you omit `name`, Claude Code falls back to the plugin's directory name. Skills in a plugin's `skills/` subdirectory differ here: they have their own directory name to use when `name` is absent. For a root-level skill, set `name` whenever you want the final segment to be something other than the plugin's folder name.